**Halting one job without pulling the plug**

When a customer cancels an order at a translation agency, the on-call developer logs in to the agency's server and kills processes until the matching agent job disappears. Last week that took down an unrelated job too. She wants a Cancel button aimed at exactly one piece of work.

For self-hosted environments (`type: "self_hosted"`), Claude Managed Agents (beta) keeps a work queue, and StopWork stops a work item that has been claimed:

```http
POST /v1/environments/{environment_id}/work/{work_id}/stop
anthropic-beta: managed-agents-2026-04-01
anthropic-version: 2026-10-21
x-api-key: <key>
```

The path names the environment and the particular `work_id`, so the button needs both values. This endpoint authenticates with `x-api-key`. A Python or TypeScript backend can call `client.beta.environments.work.stop`, which sends the beta header without extra code.